**Q: We have a mod installed in Claude Code that touches subagent launches. If Claude passes its own model when it starts a subagent, which one gets used?**

The mod's choice. When an installed mod sets a model in its `agent.spawn` hook, Claude Code runs the subagent on that model in place of the per-invocation `model` parameter, the value Claude can supply when it starts a subagent.

Suppose Claude starts a subagent with the alias `opus` while the mod's `agent.spawn` hook sets Haiku: the subagent runs on Haiku. If a subagent keeps turning up on a model other than the one Claude asked for, look at whether one of your installed mods sets a model in that hook.